**Handoff memo: caching change for the report-writing agent (Claude API, Python)**

This change places an explicit cache breakpoint on the agent's static system prefix. A cache probe is included in the same diff so that you can measure the effect yourself. A cache probe sends one representative request to the Claude API twice, byte-identical, and reports usage for both responses.

`representative_payload()` and `post_for_usage()` are our own helpers: one returns a typical serialized request, and the other sends it and returns the response's usage figures as a dict.

```python
import sys
from agent import representative_payload, post_for_usage

payload = representative_payload()
runs = [post_for_usage(payload), post_for_usage(payload)]

for n, usage in enumerate(runs, start=1):
    print(f"request {n}")
    for meter in ("input_tokens", "cache_creation_input_tokens",
                  "cache_read_input_tokens", "output_tokens"):
        print(f"  {meter} = {usage[meter]}")

if runs[1]["cache_read_input_tokens"] == 0:
    sys.exit(1)
```

To use it:

- Run the script on the code without the caching change and save the output.
- Apply the change and run it again.
- Compare the eight printed numbers from each run: `input_tokens`, `cache_creation_input_tokens`, `cache_read_input_tokens` and `output_tokens` for request 1 and for request 2.
- Check the exit status. It is non-zero when request 2 shows 0 for `cache_read_input_tokens`.

Each run spends real tokens, so please approve the spend before starting. The probe may also execute the agent's tools, and because one of them overwrites saved reports, use the scratch environment.